There are two routes to the same tasks on a self-hosted Claude Managed Agents server. One calls the server's API, either from code or with the `ant` CLI. The other needs no code and no installed tooling: creating agents, running sessions, and managing skills, memory stores, credential vaults, and environments all happen in a browser. That second route is the console that the server serves.